**Lite report, no images anywhere. Did my runner break something?**

Missing images are expected there. The lite report in the `/claude-api hillclimb` workflow renders no artifacts. It links each trace file (a case's recorded conversation), and both you and the analyzer, which reads transcripts to propose changes to your Claude app, open the files named in `ref` directly.

Those paths still matter for that reason. Keep every attachment `ref` relative to the flow root, whether you use the full or the lite report:

```json
"attachments": [{"kind":"pdf","ref":"baseline/inputs/case_3.pdf","alt":"source doc"}]
```

Rendering in a Transcripts tab requires the full viewer.